**Moving a workflow from the claude.ai chat interface to the Claude API. It's an agent loop with hundreds of steps. What feature should manage the history?**

Server-side compaction. On the Claude API it is the primary context management strategy for long-running conversations and agentic workflows, and a loop that long is such a case. Any conversation that keeps growing eventually approaches the context window limit, meaning the cap on the text the model can reference.

Don't carry over assumptions from the chat product. Chat interfaces such as claude.ai can also manage the window on a rolling "first in, first out" basis, whereas standard API behavior preserves previous turns completely as they accumulate.